A research lab's project has ended, and the lab manager wants to shelve the notes its agent accumulated. She assumes she can bring them back into service next semester if the project resumes.

She can't. According to the Anthropic Terraform provider's documentation for the `anthropic_beta_memory_store` data source, archiving a memory store (a named container for agent memories) can't be undone. An archived store can't be attached to new sessions. Its memories can't be created or updated, and the store itself can't be updated.

Some operations remain after archiving. The memories can still be read and deleted, their versions can be redacted, and the store can be deleted. If the manager expects an agent to use the store in a new session next semester, she should leave it unarchived. The data source's `archived_at` attribute is `null` as long as the store hasn't been archived.